**Q: Am I right that in fsi-strip-profile the heading of a slide section lives in the same textbox as its bullets?**

You are. The spacing principles of the fsi-strip-profile skill, in Anthropic's investment-banking plugin (anthropics/financial-services), put the header and bullets in the same textbox, with no separate header textbox. Gaps are not hardcoded; paragraph spacing handles them. The skill's Python helper sets the spacing like this:

```python
p.space_after = Pt(6)  # Small gap after header

# Bullet paragraphs
for bullet in bullets:
    p = tf.add_paragraph()
    p.text = bullet
    p.font.size = Pt(bullet_size)
    p.space_after = Pt(3)
```

That leaves 6 points after the header and 3 points between bullets. If content overflows, the principle is to reduce the font by 1pt rather than remove content.